`code_execution_20260521` differs from `code_execution_20260120` in its tool description, not in its runtime, which the two Claude API code execution tool versions share. The newer description informs Claude of the 90-second wall-clock limit on each Python cell in programmatic tool calling, the feature that lets sandbox code call the request's other tools. Knowing the limit, Claude can budget long-running cells. On Claude Haiku 4.5, programmatic tool calling isn't available and this version behaves like `code_execution_20250825`.